**Why there is no web address for the Claude Science desktop app**

Seeing Claude Science in a browser tab on Linux or macOS doesn't make it a website. The tab shows a local application, so no public address leads to it. A Mac may instead show a dedicated window after an update switches it over, and Windows always uses one. With a remote Linux server, the sign-in link gets to the browser through an SSH tunnel. The entry points for the closed Claude Science desktop app are the Dock or Applications on macOS, the Start menu on Windows, and the `claude-science` command on Linux.